When an MCP server should see the agent as the caller instead of you, and you would like to avoid holding any token or secret that needs creating, storing or rotating, Claude Managed Agents has a beta feature for the job. Your organization has to be granted it first, through the form at https://claude.com/form/workload-authorization-grants. Its design follows the draft specification `draft-carleton-workload-authz-grant`, it sits within agent identity, and it is called workload authorization grants, abbreviated WAG.